A project arrives with no README, functions without docstrings or comments, no unit tests, a logic bug and tangled code that is slow and hard to read. Each gap maps to a task that claude-sonnet-5-6 or another supported model can take on: generating documentation, creating tests from an analysis of the implementation, debugging anything from syntax errors to logic issues, and refactoring through targeted edits. On Claude Platform, these are the typical uses of the text editor tool.